**Q: Writing up a latency test on our Claude API app for my team. Is before-and-after seconds enough? Our best result costs extra, if that matters.**

Seconds alone aren't enough, and the extra cost does matter. The claude-api skill's `/claude-api latency-optimize` workflow reports three things together: seconds, quality and cost. Each result should show the wait, what happened to answer quality, and what it costs.

Because your best result depends on paying more, add a second figure beside it: what the changes that add no cost achieve on their own. Your team can then see how much of the improvement arrives without a higher bill and how much comes from the added spend. If you have no eval to test answer quality, label the timings "quality not checked".